When a hotel manager interrupts the agent during a bulk room-rate update, she expects the update to halt. The rates kept changing anyway, because the hotel's own code was still looping through rooms.

Her agent runs on Claude Managed Agents (beta, header `managed-agents-2026-04-01`) with async tools, which let it work while tool calls run. The server can close a call while client code is running it, such as at an interrupt. The server then ignores the client's result, but the client's code keeps running.

The client should watch the event stream for the server's error result on that call. The server writes a `user.custom_tool_result` event when it closes a custom tool call, so the client can't assume that it sent every such event. It matches the event to the call by ID and can then stop its loop. A self-hosted worker can also still run the closed call.